Server-side buffering is what lets a Claude Managed Agents event stream sit unread for a while. Once the stream is open, it buffers events on the server, so the client is free to work through the history before reading from it. A lossless reconnect therefore separates opening the stream from consuming it, as in this TypeScript outline:

```ts
// 1. open
const stream = await client.beta.sessions.events.stream(session.id)
// 2. read history
for await (const event of client.beta.sessions.events.list(session.id)) { /* ... */ }
// 3. consume
for await (const event of stream) { /* ... */ }
```